**Using `RedisSessionStore` with `query()`**

`RedisSessionStore` is the Claude Agent SDK for Python's reference Redis implementation of `SessionStore`, the transcript storage protocol. After copying it into your project, construct it with a `redis.asyncio` client and a `prefix`, then hand it to `query()` through `ClaudeAgentOptions(session_store=store)`. The client must be created with `decode_responses=True`: the adapter calls `json.loads` on each `LRANGE` element and expects `str`, not `bytes`.

```python
import redis.asyncio as redis
from claude_agent_sdk import ClaudeAgentOptions, ResultMessage, query

from redis_session_store import RedisSessionStore

store = RedisSessionStore(
    client=redis.Redis(host="localhost", port=6379, decode_responses=True),
    prefix="transcripts",
)

async for message in query(
    prompt="Hello!",
    options=ClaudeAgentOptions(session_store=store),
):
    if isinstance(message, ResultMessage) and message.subtype == "success":
        print(message.result)
```